**I've had custom slash commands in `.claude/commands/` for ages. Someone said skills replaced them in Claude Code, so are mine about to break?**

Your existing command files continue to work. What's true in that comment is that skills are the recommended successor to custom commands. A skill is a `SKILL.md` file with instructions, knowledge, or a workflow. These two files show how the formats line up:

```
.claude/commands/deploy.md
.claude/skills/deploy/SKILL.md
```

Either one creates `/deploy` in Claude Code, and both work the same way. You can leave the commands you already have in place and write new ones as skills, since that's the recommended format.